**Clearing logs Claude has already finished with**

*My debugging agent has Claude read log files one after another. Once Claude rules a log out, it's useless, yet the requests keep ballooning. What fits this?*

Context editing, which is in beta, is the feature for long tasks full of tool results Claude no longer needs. Your agent resends the full text of every previously read log with each new request. By the 20th log, a request is carrying 19 logs that have already served their purpose. Context editing clears out old tool results, here the logs, once a request passes a token count you choose. The API swaps the oldest results for placeholder text and leaves the most recent few intact.